At a freight company, Dana added note-keeping to a Claude agent that plans delivery routes. She put the tool entry in her requests and ran a test, then looked for the notes and found none. The response had ended with Claude asking to create a file, and nothing had acted on the request.

This is how the Claude API's memory tool is meant to work. It lets Claude keep notes in files outside the conversation, but like a tool Dana defines herself, it neither saves nor reads anything on its own. Claude asks to use it with one of six commands: `create`, `view`, `str_replace`, `insert`, `delete` or `rename`. Dana's code has to receive the command, check its path, do the actual saving or reading, and send the result back to Claude. Until she writes that code, no note is stored.